A simple acknowledgment in Slack is better expressed as an emoji reaction than as a written reply. Adding a reaction, however, is something the Slack plugin's MCP tools can't do, so Claude is instructed to suggest, where appropriate, that the user do it by hand. Both the preference and the limitation are recorded in `slack-messaging`, a skill of the partner-built Slack plugin in the anthropics/knowledge-work-plugins GitHub repository.